The removal of fast mode for Claude Opus 4.8 on November 30, 2026 left the model itself available. Staying on it meant looking in three places:

- Direct requests to `claude-opus-4-8`: remove `speed`.
- Claude Managed Agents: update each agent that sets `speed: "fast"` on this model.
- Fast mode requests that can fall back to it, through server-side fallback or the SDK middleware: check the `speed` setting of the model's fallback entry.